**What should I log so that whoever debugs preserved thinking later can tell intended prompt changes from accidents?**

Record every deliberate re-render boundary. Under preserved thinking, the Claude API check on models like Claude Fable 5.2 that binds `thinking` blocks to the conversation that produced them, the system prompt stays frozen for a conversation and is rendered afresh in three cases: a new conversation, a user-invoked reset, and a request after compaction that sends no thinking blocks. The prompt is expected to differ at those points. Declaring each one in your logs stops someone who compares consecutive requests from mistaking that expected diff for a bug.